An airline's tooling team uploads new builds of two plugins on the same afternoon. Crew planners see their update right away, while maintenance staff still have the old build. In the Claude Enterprise Plugins API, the likely cause is the pin, which holds a plugin on a chosen version.

After `POST /v1/organizations/plugins/{plugin_id}/versions`, an unpinned plugin normally serves the new version to members as soon as it is stored. When content scanning is on, members can lose the plugin after such an upload. A pinned plugin stores the version without serving it until someone chooses it.

The plugin's `served_version_pinned` field shows whether it is pinned. To release the maintenance build, send `POST /v1/organizations/plugins/{plugin_id}` with `served_version_id` set to the new version's ID, using the `write:plugins` scope. When content scanning is on, that version must be one that members can be served.